`computer_toolset_20260801`, the toolset version with which Anthropic's computer use tool became generally available, has zoom on by default. The toolset is made up of members, and each member can be configured through `configs`. Anthropic described both points, the zoom default and the per-member configuration, in the claude.com changelog entry that announced the tool's exit from beta.